Mei, a student setting up her laptop for a weekend project, wonders why a sample agent that only needs repository information from GitHub mentions containers at all.

The reason lies in how the Observability Agent, a Claude Agent SDK recipe in Anthropic's claude-cookbooks repository, reaches GitHub. The agent connects to the GitHub MCP server via Docker. In the architecture diagram, the GitHub MCP Server leads to a Docker container, and that container leads to the GitHub API:

```mermaid
    GitHub --> Docker[Docker Container]
    Docker --> API[GitHub API]
```

The sequence diagram labels the agent's first message to the MCP server "Connect via Docker". Docker is therefore part of the route between the agent and GitHub's data: agent, then GitHub MCP Server, then Docker container, then GitHub API.